**`Diffs didn’t load` and `Couldn’t load the diff view or code colors`**

Claude Code in VS Code can show `Diffs didn’t load` or `Couldn’t load the diff view or code colors`. Both messages report that the display of diffs, the views of code changes, failed to load. Two recovery options apply to either message: click a diff to try again, or reload the VS Code window.